A sell-side associate, Anneliese, is reviewing a company summary before her senior analyst sees it. Its valuation table shows ratios based only on past results, and she has to decide whether that is acceptable.

It depends on what data was available. In the Valuation Snapshot of the Equity Research Tear Sheet, the tear-sheet skill of the S&P Global plugin (anthropics/financial-services) states: "Forward multiples are mandatory when available from the tools." Forward multiples are valuation ratios based on expected results, and trailing multiples use past results. The skill's reason is that analysts value companies on forward earnings, so showing only trailing multiples when forward data exists is a significant gap.

If forward multiples aren't available, the skill tells Claude to show trailing only and add the note "Fwd estimates N/A." Anneliese should look for that note and question the sheet if it is missing.